**Worked example: an owner asks for a tool that canva-creator doesn't name**

Suppose a shop owner is using the canva-creator skill from Anthropic's Small Business plugin (repository anthropics/knowledge-work-plugins). The skill turns an approved content brief into a campaign in five sequential stages, each gated by owner approval:

```
brief → calendar → asset inventory → Canva designs → copy → HubSpot staging
```

The owner says she would like the campaign to use another tool she already works with, one that appears nowhere in the skill's instructions. The skill sets out what should follow.

1. **Claude offers `build-connector`.** The connectors that canva-creator names, meaning its links to outside tools such as Canva and HubSpot, are the paths that have been tested, and they don't mark the limit of what the flow may use. The skill therefore tells Claude to offer the `build-connector` skill. The same offer applies when the tool she wants simply isn't connected yet.

2. **The connection follows a fixed order.** According to canva-creator, `build-connector` begins by checking the connector directory. Zapier is the route it takes otherwise. Hand-building an integration against the tool's raw API is something it never does.

3. **The tool joins the campaign flow.** With the connection in place, the owner's tool becomes part of canva-creator on the same footing as any other optional connector.

4. **The approval gates still apply.** The newly connected tool falls under the same gates as the rest of the skill, where every step needs the owner's explicit approval. One such gate is Checkpoint 1, the approval of the calendar, which the skill says never to skip.